"Always-blocked directories" is the list in Anthropic Sandbox Runtime (srt) of locations that refuse writes even within an allowed write path. It has the IDE directories `.vscode/` and `.idea/`, the Claude config directories `.claude/commands/` and `.claude/agents/`, and git's `.git/hooks/` and `.git/config`. When the working directory is a git worktree or submodule, `.git` is a file; on Linux srt blocks that file, leaving it readable but impossible to change, move or remove.